**Shape of one verifier key object in `log_keys`**

A `log_keys` item from `GET /v1/compliance/transparency_log/keys` describes one checkpoint verification key of the Access Transparency transparency log (beta, Compliance API) with five strings:

```json
{
  "verifier_key": "axt.anthropic.com/25f6429a-3293-49bf-afed-cb312911554b+<key_hash>+<base64 key>",
  "key_hash": "<8 lowercase hex digits>",
  "fingerprint": "<64 lowercase hex digits>",
  "algorithm": "ecdsa_p256_sha256",
  "public_key": "<base64 DER SubjectPublicKeyInfo>"
}
```

`verifier_key` is a C2SP note-verifier string of the form `<origin>+<key_hash>+<base64 key>`. `fingerprint` is the SHA-256 of the DER `SubjectPublicKeyInfo`. `algorithm` takes values such as `ecdsa_p256_sha256` or `ml_dsa_65`, and a verifier skips any key whose algorithm it does not support.